An event-planning assistant kicks off a separate multi-agent job for each vendor category of a trade show: catering, lighting, signage and so on. All of them belong to one session. Ten jobs start, and the eleventh is refused.

The refusal comes from `workflows.max_open_runs` on the self-hosted Claude Managed Agents server. It sets the most dynamic workflow runs that one session can have open, and a session at the limit can't start another. The environment variable is `CMA_WORKFLOWS__MAX_OPEN_RUNS`.

Raising it won't help, because the default of `10` is also the maximum. An operator can only lower the value, down to `1`. The planner's developer has to design around the cap, for example by combining categories into fewer runs, holding the eleventh until fewer than ten are open, or spreading the categories over more than one session.